"Works in MCP Inspector or Claude Code CLI but not claude.ai" is a frequent complaint from MCP server developers. With those local clients, a redirecting URL stops the attempt at once, which exposes the mistake right away. In claude.ai the request continues to the new host without its credential, and the problem only appears afterward as an authorization error. The underlying cause is a cross-host redirect on the registered connector URL.